**What name, namespace and key does the replacement Secret need for a Helm MCP tunnel?**

*We store the Claude Enterprise connect token ourselves, with no secrets tool.*

Use the `mcp-tunnel` namespace, the key `connect-token`, and a timestamped name:

```bash
(
  printf 'Connect token: '; read -rs TOKEN; echo
  [ -n "$TOKEN" ] && printf %s "$TOKEN" |
    kubectl -n mcp-tunnel create secret generic "tunnel-connect-$(date +%Y%m%d%H%M)" \
      --from-file=connect-token=/dev/stdin
)
```

Paste the new token at the prompt. The `[ -n "$TOKEN" ]` test stops the command from creating anything when the token is empty. On success `kubectl` prints the new Secret's name, which is the value for `tunnel.connectTokenSecret`. If your install has another install name, use it in place of `mcp-tunnel`.